**Claude API keys are confidential**

A Claude API key, the credential that unlocks the Claude API, should be treated like a personal password and never shared. Each person who needs access to the Claude API should obtain a key of their own rather than borrow one. The key should also be left out of public discussions, emails and support tickets. That rule has no exception for Anthropic: even a message exchanged between the key's owner and Anthropic should not contain the key.